**Decision guide: what should an ElicitationResult hook return?**

In Claude Code, an `ElicitationResult` hook sees a user's response to an elicitation (an MCP server's request for user input) before the MCP server does. Choose the output by what the server should end up receiving.

**The server should get exactly what the user sent.** Print nothing and exit 0.

**The server should get a refusal and none of the submitted values.** Exit 0 and print a decline. The server receives `decline`, without the user's values.

```json
{
  "hookSpecificOutput": {
    "hookEventName": "ElicitationResult",
    "action": "decline"
  }
}
```

**The server should be told that the request was cancelled.** Print the same object with `"action": "cancel"`, and the server receives `cancel`. Do not pick this option to hold back what the user typed. Returning `"decline"` is the way to withhold the submitted values.

**The hook should block without building that object.** Two other signals block the response: exiting with code 2, or printing a top-level `"decision": "block"`. With exit code 2, Claude Code ignores a `hookSpecificOutput` printed by the same hook. A top-level block overrides an `action` in the same output. Check the Claude Code version before relying on `decision`, since Claude Code ignored a top-level `decision` from `Elicitation` and `ElicitationResult` hooks from v2.1.105 until the fix in v2.1.284.

Whenever the choice involves a `hookSpecificOutput` object, include `action` in it. An object without that field is ignored by Claude Code, so it neither changes nor blocks anything.